Before a curriculum director lists an AI workshop in the district's fall catalog, she needs to fill in two fields on a form: who holds the copyright on the materials, and what license they carry. She had planned to email around and guess if nobody replied.

For the Train the Trainer kit in the Claude Academy course "AI Fluency for pK-12: Train the Trainer," both answers are stated. The kit is copyright 2026 Anthropic and the American Federation of Teachers. It is released under the CC BY-NC-SA 4.0 license. She enters both organizations as copyright holders, with the year 2026, and writes "CC BY-NC-SA 4.0" in the license field for the kit that her facilitators will use.